Asked to estimate the work for sourced answers in a library makerspace's equipment helper, a developer lists tasks: split the laser-cutter manual, number the pieces, teach Claude a reference format, parse the output. The citations feature of the Claude API covers much of that in three stages.

1. **The developer provides documents.** Supported formats are PDF, plain text and custom content. Each document gets `citations.enabled=true`, and one request can't mix enabled and non-enabled documents.
2. **The API processes them.** It chunks PDF text and plain text into sentences. Custom content blocks are used as supplied.
3. **Claude responds with citations.** These reference specific locations: 1-indexed page ranges for PDFs, 0-indexed character ranges for plain text, and 0-indexed content block ranges for custom content.

Only text can be cited, so images in the manual can't be referenced.